**Choosing columns for a key inventory**

Owen, an IT analyst at a manufacturing company, keeps a hand-typed spreadsheet of the encryption key setups in his Anthropic organization. He would like to fill each row from real data and wonders which columns he could use.

The Claude API's Get External Key endpoint, `GET /v1/organizations/external_keys/{external_key_id}`, returns one CMEK external key config. Its example 200 response has these fields:

- `id`, such as `"ekey_01SDCCSbTxrXDpWc1phhtcfK"`
- `attachment`, such as `{"type": "attached"}`
- `created_at` and `updated_at`, such as `"2024-10-30T23:58:27.427722Z"`
- `display_name`, such as `"prod-us-key"`
- `geo`, such as `"us"`
- `provider_config`, a nested object
- `type`, with the value `"external_key"`
- `user_profile_id`, such as `"uprof_01SDCCSbTxrXDpWc1phhtcfK"`

Owen can map these names to spreadsheet columns. He should note that `attachment` and `provider_config` are objects in the example, so they need flattening.